A remote MCP server can publish its URL, its headers and its protocol versions as JSON at its MCP URL followed by `/server-card`. For a server at `https://example.com/mcp`, that location is `https://example.com/mcp/server-card`. The MCP Inspector CLI can open a connection from this document with `--server-card`, or test its hosting with the `server-card/check` method. The document is called a Server Card, and SEP-2127 is its proposal number.

```bash
mcp-inspector --cli --method server-card/check https://example.com/mcp/server-card
```